Before cache diagnostics was reported as generally available in version 1.36.0 (2026-09-28), Anthropic's command-line tool covered it as a beta feature. That beta support arrived on 2026-05-13 and was the only feature listed for its release. The release in question was `ant` CLI 1.8.0 from the anthropics/anthropic-cli repository.